`onSmartSummaryStateSupportedButDisabled` and `onSmartSummaryStateEnabledButNotStarted` are state callbacks for Smart Summary, the AI meeting summary, in the Zoom Meeting SDK for Windows. In the example from the partner-built Zoom plugin in Anthropic's knowledge-work-plugins repository, the first calls `EnableSmartSummary()` and the second calls `StartSmartSummary()`. Each acts only when its handler is non-null and `IsForRequest()` is false. Separately, `onSmartSummaryStateNotSupported()` reports an unsupported meeting and `onFailedToStartSmartSummary(bool bTimeout)` reports a failed start.

```cpp
void onSmartSummaryStateSupportedButDisabled(
    IMeetingEnableSmartSummaryHandler* handler) override {
    if (handler && !handler->IsForRequest()) {
        handler->EnableSmartSummary();
    }
}

void onSmartSummaryStateEnabledButNotStarted(
    IMeetingStartSmartSummaryHandler* handler) override {
    if (handler && !handler->IsForRequest()) {
        handler->StartSmartSummary();
    }
}
```